**The buttons under the chat input**

Caleb, a product manager, has to explain to his designers what a user-triggered workflow looks like before they mock one up. Abstract definitions have not landed, so he wants a familiar screen to point at.

Claude's official chat interface offers one. Below the chat input sit conversation starter buttons, such as "Career chat". These buttons are examples of prompts, one of the three core server primitives of the Model Context Protocol (MCP). A prompt is a predefined workflow under the user's control, and each starter button begins a predefined interaction when the person clicks it.

Caleb can open the Claude interface and ask the team who decides that the interaction starts. The user does, and that marks it as a prompt, since tools are controlled by Claude and resources by the application.